**How Claude Code evaluates a `/goal` when background work is running**

The `/goal` command in Claude Code sets a completion condition, and Claude keeps taking turns until an evaluator model judges that condition met or impossible. Normally the evaluator runs at the end of every turn. Background work changes that schedule.

Background work here means a subagent or a background shell command. If either is still running when a turn ends, Claude Code does not evaluate the goal for that turn. The verdict waits for the next turn that closes with nothing running in the background.

The evaluator's limits make this ordering easy to follow. It calls no tools, so it cannot run the tests or open a log file for itself. Its judgment rests only on what Claude has already surfaced in the conversation. Consider this goal:

```text
/goal all tests in test/auth pass and the lint step is clean
```

While the test suite is still running in a background shell, its final result is not yet in the conversation for the evaluator to read.

You do not need to restart the loop by hand. As soon as the subagent or command finishes, Claude Code hands its result to Claude as a new turn, with no prompt from you.

A task that never finishes is handled by check-ins, available in Claude Code v2.1.234 or later. When background work has held the goal up for 30 minutes, the default first interval, a check-in becomes due. In it, Claude Code lists the running tasks and asks Claude to read their output, to keep waiting on those that are progressing, and to fix or stop those that are stuck.